Downgrades, cheaper-model routes and fallbacks share one risk on the Claude API: the model that takes over may be unable to read the thinking blocks already in the conversation. Each block's `signature` records the model that produced it, and preserved thinking runs a model check on that record when the block is replayed. A failure here arrives without a header and without a `pattern` value. Its name is `model_binding_mismatch`.